**We run HashiCorp Vault Enterprise with a custom KV path and our own certificate authority. How do I point a self-hosted Claude Managed Agents server at it?**

Set `secret_store.type: hashicorp_vault` and give the Vault server's `https://` URL in `secret_store.address` (`CMA_SECRET_STORE__ADDRESS`), which is required. Three optional settings cover your setup. `secret_store.mount` is the path of the KV version 2 secrets engine and defaults to `secret`. `secret_store.namespace` is the Vault Enterprise namespace that contains the mount and the login method. `secret_store.ca_cert_file` points to a PEM file with the certificate authority that signed Vault's certificate.

A prefix ending in `/` and exactly one login method are also needed. With placeholder values:

```yaml
secret_store:
  type: hashicorp_vault
  prefix: cma/
  address: https://vault.example.com
  namespace: platform
  mount: agents-kv
  ca_cert_file: /etc/cma/vault-ca.pem
  token_file: /etc/cma/vault-token
```